Engineering velocity roughly 3x faster is the internal result one startup reported from using Claude Code for debugging, documentation, architecture and code generation. Two other teams at the same company also depend on AI: support operates on Claude with a connection to the live backend, and marketing creates company content using the in-house agent Virale. These details come from Anthropic's case study of ChatPlace, an AI growth platform for creators.